Project folders tend to mix formats: a JSON config, an animated GIF, a .js source file and some .md notes. Each of those is an accepted upload when Claude works in its server-side sandbox. JSON falls under data, next to CSV, XML and Excel files in .xlsx or .xls form. GIF is an image type along with JPEG, PNG and WebP. The .js and .md files are text, as are .txt, .py and similar. These three categories are what the code execution tool in the Claude API supports.